A developer-experience lead wants to interview the colleagues who use her team's deployment plugin, but her usage report lists only totals. Sending a company-wide survey has drawn few replies.

Get Plugin Usage in the Claude API can break results out per member. Rows contain `user_id` only when the request grouped by `user_id`, so she adds that grouping with a key that has the `read:analytics` scope:

```bash
curl "https://api.anthropic.com/v1/organizations/analytics/plugins?group_by%5B%5D=user_id" \
    -H 'anthropic-version: 2026-10-21' \
    -H "Authorization: Bearer $ANTHROPIC_API_KEY"
```

The query string is `group_by[]=user_id` with URL-encoded brackets. The value returned is the tagged user identifier, which has the form `user_...`. The same tagged ID is accepted in `filter[]` as `user_id`, which lets her narrow a later request to one member.